**Who gave the Google Cloud talk at Anthropic's developer conference in San Francisco, and when was it?**

That was Ivan Nardini of Google Cloud. His session, titled "Building with Claude on Google Cloud," was part of Code w/ Claude 2026 San Francisco, Anthropic's developer conference. It took place in San Francisco, USA, on May 6, 2026, in a half-hour slot running from 04:05PM to 04:35PM. The session page offers a recording, and Anthropic presents the keynotes, demos, and conversations recorded at Code w/ Claude 2026 San Francisco as ready to replay.